**Memo to estimators: matches that deserve a second look**

Two kinds of agreement in plant data can mislead a quote, and the data-consolidate skill in the Claude for Manufacturing plugin has a rule for each.

The first concerns revisions. To compare keys, the skill runs a normalization ladder in a set order: trim, then case, punctuation, leading zeros and finally the revision suffix. It compares normalized forms, keeps each original verbatim and logs every normalization that fires; the ladder, the six keys and their sources of truth are documented in `reference/join-keys.md`. Routings, the lists of operations and time standards for a part, are where removing a revision does harm. A routing written for a revision other than the one being quoted or held as current is reported as a *routing revision mismatch*, class 4 of the skill's mismatch classes, and for routings that class has no automatic fix. Forcing the join by stripping the revision would price the new revision on the operations of the old one. A separate finding, *routing with no matching part*, covers a routing whose part is absent from the item master, and it is an orphan (class 1).

The second concerns booked hours. The backflush check runs in code across every actuals row and sets `actuals_confidence: probable_standard` under either of two conditions:

- actual run hours ÷ quantity matches the routing's run standard within 1%;
- two or more work orders for the same part and operation agree on run hours per unit within about 1%.

The skill's reasoning is that an ERP posting the standard produces numbers this tidy, and real shop time does not.